**Keeping a project off Opus 4.6 with a shell command**

To stop requested switches to Opus 4.6 in Claude Code on macOS or Linux, a shell one-liner can pull `to_model` out of the JSON input with `jq`, print a reason on stderr and exit 2 when the ID contains `opus-4-6`. If `jq` can't read the input, it exits 2 as well. Register it as a `command` hook on PreModelSwitch, which needs v2.1.251 or later:

```json
{"hooks":{"PreModelSwitch":[{"matcher":"claude-opus-4-6","hooks":[{"type":"command","command":"TO_MODEL=$(jq -er '.to_model // \"\"') || { echo \"Blocked: can't read hook input\" >&2; exit 2; }; case \"$TO_MODEL\" in *opus-4-6*) echo 'Opus 4.6 is retired for this project. Use a newer model.' >&2; exit 2;; esac"}]}]}}
```